# Four terms to learn before using Claude Managed Agents sessions

**Agent and environment.** In Claude Managed Agents, these two resources come first. Each is created separately, ahead of any session, and the call that creates a session refers to them by ID. The Python SDK names the two parameters `agent` and `environment_id`.

**Session.** A session is one instance of an agent inside an environment. It holds the conversation history across multiple interactions. Sessions are stateful resources, so a transcript persists until you delete it. Managed Agents is not eligible for zero data retention (ZDR); the one exception is self-hosted Managed Agents under Legacy ZDR.

**User event.** A user event, such as `user.message`, is what sets a session to work. The standard lifecycle has two steps: create the session, then send the event in a second request. The shorter route puts events in a non-empty `initial_events` list on the create call. That call starts the agent loop, and the session is created in the `running` status with no follow-up request.

**Beta.** The feature carries the beta header `managed-agents-2026-04-01`, and Python code reaches sessions through `client.beta.sessions`. It is in beta on the Claude API, Claude Platform on AWS, Claude Models on Google Cloud (Anthropic managed) and Amazon Bedrock. On Amazon Bedrock, most of the standard session samples need changes and some parts don't apply.

The first of the two steps looks like this in Python, where `client` is the SDK client and `agent` and `environment` already exist:

```python
session = client.beta.sessions.create(
    agent=agent.id,
    environment_id=environment.id,
)
```